When a Canva autofill design shows a stock landscape graphic instead of a product photo, one cause is a wrong value in the image field. An empty string, a URL, a file path or a stale ID all produce that result silently, according to Anthropic's canva-creator skill. The fix it prescribes is to upload missing photos with `POST /v1/asset-uploads`, poll `GET /v1/asset-uploads/{job_id}` until `status == "success"`, and keep the identifier in the response. The skill, which ships in the small-business plugin, describes that identifier, `asset.id`, as the only value an autofill image field can use.